Before committing several hundred agency laptops to Claude for Government, a systems administrator wants to try Claude Desktop on one typical machine and see that it works. The deployment option for this is configuring a single machine. It suits confirming the app on a representative device ahead of a wider rollout, and it also suits setting up a small group of devices.

The administrator installs Claude Desktop on each device and enters the bootstrap address, which tells the app where to reach Claude for Government, in the app's built-in configuration window:

```text
https://<claude-for-government-host>/gateway-api/user/bootstrap
```

One caveat applies: on a device set up this way, the user can still sign in to claude.ai. That sign-in option is hidden on managed devices, where a configuration profile carries the setting.